A database-migration helper in Python has Claude hand SQL scripts to a tool, with `"eager_input_streaming": True` set on the tool definition so that scripts appear as they are generated. One large script ends partway through a `CREATE TABLE` statement, yet the tool input looked like an ordinary object.

Under eager input streaming, the server does not validate tool input, and the Anthropic Python SDK's tolerant parser returns a partial object when the input is truncated. The shape of the object will not reveal the problem. The stop reason will:

```python
response = stream.get_final_message()
if response.stop_reason == "max_tokens":
    raise RuntimeError("tool input may be truncated; not running it")
```

Place this check ahead of any tool execution in the `client.messages.stream(...)` loop. It does not replace input validation, because malformed JSON can also produce a silently truncated object.